**Q: If I ask Claude Sonnet 5 or Claude Fable 5 about something from March 2026, can I count on the answer?**

Treat it with caution, because March 2026 falls after the knowledge cutoff of both models. Claude Sonnet 5 and Claude Fable 5 were each trained on data up until January 2026. A knowledge cutoff is the date where a model's training data ends, and Claude models may not be aware of events or information from after it, so either model may not have accurate information about March 2026. Later models in the same lines have later dates: Claude Sonnet 5.5 and Claude Fable 5.1, for instance, were both trained on data up until June 2026.